**Q: My Claude Code hook fires when `.envrc` changes. How does the script know which file it was, and whether it got deleted?**

A FileChanged hook, which runs when a watched file changes on disk, receives two fields on top of the common input fields. `file_path` holds the absolute path of the file, and `event` says what happened to it: `"change"` for a modified file, `"add"` for a newly created one, and `"unlink"` for a deleted one. For your deletion case, test for `"unlink"`. A command hook reads this JSON on stdin, and an edit to `.envrc` produces input like this:

```json
{
  "session_id": "abc123",
  "transcript_path": "/Users/.../.claude/projects/.../transcript.jsonl",
  "cwd": "/Users/my-project",
  "hook_event_name": "FileChanged",
  "file_path": "/Users/my-project/.envrc",
  "event": "change"
}
```